One engineer, CTO Jack Stettner, was building an account management product in November 2025 with Claude Code as his development tool and the Claude Agent SDK running inside the product. It turns customer activity and interaction signals into an AI-powered model of each account, identifying which customers need attention and the reason, spotting early dissatisfaction to head off churn, and either recommending expansions or driving them autonomously. That product is Ambral.